Confirming that a customer is no longer marked as eligible for zero data retention (ZDR) on Claude Platform takes no extra request. The update that removed the mark returns the user profile, and the evidence is an absence: `efs_edc_20261119` is missing from `policy_attestations`. That update uses the beta `platform-efs-attestation-2026-11-05` and sends `null` for the key. Make it only after you've stopped sending the customer's requests with ZDR, because removing the mark doesn't stop them.